**Local environment serving with Remote Control in Claude Code**

Serving a local environment from Claude Code became possible for all users on February 24, 2026, when version 2.1.51 gave external builds a new subcommand for the purpose. Its name is `claude remote-control`. A further rollout step followed on February 25, 2026: release 2.1.58 reported that Remote Control was being extended to more users.